**Checking the rows a mod appends to the conversation**

A Claude Code mod can add rows to the conversation with `$.session.append`, and a test may need to confirm which rows were added and in what order. The test kit in `claude-code/testing` can record them: after the mod runs, calling `appended()` on a mock session returns the rows with the oldest first. You get that mock session from `mock.session(on)`, passing the test function's `on` argument. This helper needs Claude Code v2.1.293 or a later version.